Generic answers from an AI usually trace back to missing context about the scientist's work. The remedy is to supply the research, the methods and the goals, and to set things up so this information carries over from one session to the next. Claude Academy's AI Fluency for Scientists (beta) shows how to do that in the lessons titled "Give AI the context and goals it needs".